A hook or script that calls `claude` on the remote machine needs its own Claude Code sign-in there, and so does running `claude remote-control` by hand in a remote shell. Once you sign in on that machine, the sign-in remains saved until you log out there. The SSH session itself needs no such step, because Claude Desktop signs that one session in with your Claude account and nothing else on the machine.